**Gateway errors and 529s from the Compliance API: same handling as a transient 500?**

Mostly. Compliance API 502, 503, 504, and 529 responses are generally transient, so retry them with exponential backoff that begins at 1 second and doubles up to 60 seconds. Four kinds of 503 fall outside that rule:

* A small set of 503s from the local session endpoints (sessions that run on users' machines). These depend on an organization's settings or encryption key rather than on load.
* A 503 with `error.details.error_code` set to `deletion_not_run` that carries `x-should-retry: false`.
* A 503 whose code is `organization_data_location_unknown`.
* A 503 from the Security posture endpoint, which can keep recurring for one organization.

Check for these four before your generic backoff loop takes over.